**Q: Cheapest Claude setup = smallest model that passes my eval?**

Often it isn't. The cheapest configuration on the Claude API is frequently a stronger model run at lower effort, where effort is the setting, stepped from low to high, that you choose alongside the model. A stronger model tends to spend fewer tokens on the same task, so it can beat a weaker tier on cost as well as on score. Treat that token saving as a measured direction. It has no fixed magnitude, so you can't apply a standard discount. To find out whether it holds for your app, evaluate model tier and effort together on your own eval.